`timeFormat` and `timeZone` are the two Claude Code settings that shape the clock in the turn duration message, the line shown after each response, such as "Cooked for 1m 6s · done 6:05 PM". The time that follows "done" marks when the turn finished. `timeFormat` controls how that time is formatted, and `timeZone` controls the zone it is given in. A separate key governs whether the message appears at all: `showTurnDuration`, which is `true` by default and hides the line when you write `"showTurnDuration": false`.